Hosting decides the first move when adding end-customer attribution to Claude in Microsoft Foundry. With Azure hosting, speak to your Anthropic account team ahead of sending user profile IDs. With Anthropic hosting, make the user profiles in an organization on the Claude API. They have to be made outside Foundry because the endpoints under `/v1/user_profiles` aren't available on that platform.